Claude Opus 5.6, with the model ID `claude-opus-5-6`, is built for long-running agentic coding and knowledge work. Most workloads on Claude Platform start with it. The model suits complex agentic coding and enterprise work, with example use cases that include multihour autonomous coding agents, large-scale refactoring, complex systems engineering, vision-heavy workflows, and computer use.